Before booking a hotel through a chat, a schoolteacher asks a simple question: would she have to type her card number into the conversation, and who would be able to read it?

According to the LetsFG listing in the Claude marketplace, she would not enter it in the chat. Payment for LetsFG bookings runs on letsfg.co, outside the conversation with Claude. The listing also says that neither Claude nor LetsFG sees the user's card details. In practice the teacher uses Claude with the LetsFG plugin to search for and choose a flight or hotel, and the payment step takes place on the letsfg.co site. These statements about payment handling are LetsFG's own.